The orchestrator-workers pattern has one central LLM, the orchestrator, analyze a task and decide at runtime which subtasks to hand to worker LLMs. As presented in the Claude Cookbook recipe "Orchestrator workers" (published December 19, 2024), the breakdown adapts to the specific input. The recipe's Python example took a product description request and produced several variations of marketing copy, each tailored to a different audience and context. The developer never listed those variations beforehand, since the orchestrator chose them after reading the request.